**Who secures what in an MCP tunnel on Claude Platform**

An MCP tunnel, a research preview feature of Claude Platform, connects a workspace to Model Context Protocol (MCP) servers on a private network. Two components run on your side: cloudflared, Cloudflare's outbound connector, and Anthropic's proxy, which terminates the inner TLS layer and routes requests. Security work is divided between two parties.

Anthropic has three duties. It controls access to the tunnel, it validates your CA certificate before it connects to your proxy, and it ensures that Claude sends requests only to tunnels that your organization owns.

Your organization's list is longer:

- Secure the tunnel tokens and TLS private keys.
- Manage the server certificate and renew it ahead of expiry.
- Configure OAuth on every MCP server.
- Restrict network access for the proxy and the MCP servers.
- Follow the deployment guidance.
- Notify Anthropic if you suspect a breach.
- Answer for all content and traffic that transits the tunnel, and comply with applicable third-party acceptable-use policies, Cloudflare's among them.

The first item guards against a specific attack. Someone who holds your tunnel token together with one of your TLS private keys could pose as your proxy and read MCP request payloads. Both are high-value secrets.

Cloudflare is the third participant. It supplies the outbound transport and acts as a subprocessor for the research preview. Request and response payloads are unreadable to it, but four kinds of connection metadata reach it: the egress IP address of the cloudflared host, a cloudflared host fingerprint, connection timing and byte-volume, and the tunnel's assigned `*.tunnel.anthropic.com` subdomain. Anthropic's agreement with Cloudflare limits how Cloudflare may use that telemetry.